Claude Opus 5.5 keeps to the rules stated earlier in a conversation while adding a new version of adapted materials. In Claude Cowork, after handouts at Levels A, B and C exist (below, at and above grade), a fourth takes one line: "Add a Level A-EL version: same as Level A, with a glossary box of the five key terms in both English and Spanish, and one labeled-diagram question instead of question 3."